**Argo CD manages our self-hosted Claude Managed Agents deployment. Does that matter when I replace the sample server API key?**

It does. Before you begin on Kubernetes, turn off automated sync in Argo CD or any similar tool. The procedure, needed when upgrading from 0.17.0 or earlier with the sample key, has you edit a Secret and scale the server's Deployment to zero. With sync on, the tool can undo your changes and restart what you stopped.

Turn sync back on only when two things are true: everything is running again, and the tool's source matches what you deployed.